A game studio prototypes its level-design assistant in a sandbox organization, where long sessions stay quick because only new messages are uploaded. The production organization has Inference hooks enabled, and the team asks whether the same code can ship there.

It cannot ship unchanged. The prototype depends on message threads, the Claude Messages API beta (header `message-threads-2026-08-12` on every request) that keeps a conversation on the server through the `thread` field. Threads are not supported for organizations that have Inference hooks enabled, and the same holds for organizations with HIPAA readiness enabled.

In production, the assistant sends ordinary `POST /v1/messages` requests without `thread`, with the full `messages`, `system` and `tools` each turn. Threads do not change pricing or rate limits, so dropping them affects neither. What the team gives up is the smaller requests and the lower, steadier time to first token.